"Build the app and run it in the simulator to check the onboarding flow." A request worded like this, centered on running or verifying the app, is how you get Claude to test an iOS app in Claude Code Desktop on macOS. Send it in a session opened from the **Code** tab whose project folder is your app's project; the project qualifies as long as it builds an app for the iOS Simulator. Once the app starts in a simulator, it appears in the iOS Simulator pane, which is in public beta.